An activity event such as `claude_chat_created` carries a `claude_chat_id`, but an auditor at a Claude Enterprise organization may want the chat itself, along with its files and project. Those underlying claude.ai chats, files, and projects come from the chat, file, and project endpoints of the Compliance API. The same API lets a Claude Enterprise customer see each organization's effective settings, meaning the settings in force for it.